**`toolset_name: "browser"` on incoming calls**

`toolset_name` tells your application which toolset a Claude call belongs to, and it reads `"browser"` for members of `browser_toolset_20260801`. Because of it, a custom tool or a computer toolset member may have the same name as a browser member, `screenshot` for instance. Two limits apply on the Claude API: each request holds at most one browser toolset entry, and the name `browser` cannot be used by any other entry.

```json
{
  "type": "tool_use",
  "id": "toolu_01N7gVzFEfZjLjgsYwnrPgrF",
  "name": "screenshot",
  "toolset_name": "browser",
  "input": { "tab_id": "tab-1" }
}
```